D&B Hoovers, a connector that brings D&B commercial intelligence into Claude, has four link tools, each with a name ending in `_link_tool`. Its Claude marketplace listing gives them as `corporate_overview_link_tool`, `finance_geo_segment_report_link_tool`, `financial_health_report_link_tool` and `standardized_financial_reports_link_tool`. They count among the connector's 24 listed tools.